**`created_by.iam_user_actor`**

`created_by.iam_user_actor` describes an IAM user on the `anthropic_beta_bedrock_agent` resource, which is a Managed Agents agent on Amazon Bedrock in the Anthropic Terraform provider. It has two read-only strings. `arn` is the IAM user's ARN at the time of the request, and `iam_user_id` is the IAM user's unique ID. Renaming the user changes its ARN and not its ID.

```text
created_by.iam_user_actor.arn
created_by.iam_user_actor.iam_user_id
```